Ana's nightly report always shows exactly 20 certificates for a tunnel that she knows has more. She suspects her script is dropping rows.

The script is fine; 20 is the default page size. On the Claude API's List Tunnel Certificates endpoint, `GET /v1/tunnels/{tunnel_id}/certificates`, the optional `limit` query parameter sets the maximum number of certificates returned per page. It defaults to 20 and accepts values up to 1000. Ana raises it:

```bash
curl "https://api.anthropic.com/v1/tunnels/$TUNNEL_ID/certificates?limit=1000" \
    -H 'anthropic-version: 2026-10-21' \
    -H 'anthropic-beta: mcp-tunnels-2026-06-22' \
    -H "Authorization: Bearer $ANTHROPIC_API_KEY"
```

If results remain beyond one page, the response's `next_page` cursor leads to them. The Tunnels API is in research preview, requires the beta header shown and may change without a deprecation period.